POSIX cron is the syntax for the schedule expression of a scheduled deployment, the Claude Managed Agents (beta) resource that starts agent sessions on a recurring cadence. The fields run in the standard order:

```
minute hour day-of-month month day-of-week
```

Read that way, `"0 20 * * *"` means minute 0 of hour 20 on every day, which is 8:00 PM daily. The Claude Console can both generate these expressions and validate them.